**Q: I switched the Zoom Probe SDK video test to WebGL and kept my video element as the target. All the renderers accept the same target, don't they?**

No. According to the Probe SDK troubleshooting guide in the Zoom plugin from Anthropic's knowledge-work-plugins repository, the target depends on the renderer. The `video-tag` renderer uses an HTMLVideoElement target, while the WebGL, WebGL2 and WebGPU renderers use a canvas or offscreen canvas target. When `diagnoseVideo` returns an error or the target stays blank, the guide says to check that both the renderer option key and the target match the renderer you selected. Having moved to WebGL, you need a canvas or offscreen canvas in place of the video element.